**Design note: handling size-related 400s in a Compliance API session exporter**

The exporter reads local sessions (on users' machines) and remote sessions (in the cloud) from Claude Platform's Compliance API. Two failures arise from data volume. Both arrive as HTTP 400 with type `invalid_request_error`, and both call for a changed request.

**Remote listing.** `GET /v1/compliance/apps/sessions/remote` refuses a `project_ids[]` filter whose projects add up to more than 5,000 sessions. The exporter responds by sending fewer projects per request. Once a single project still fails, it lists without `project_ids[]` and selects sessions by `claude_project_id`.

**Local transcripts.** A page of a very large session can be too big to read, an error unique to `GET /v1/compliance/apps/sessions/local/{session_id}/messages`. The handler matches `error.details.error_code` against `transcript_page_read_limit_exceeded`. Message text is excluded from the check because it might change. Each session moves through these states:

| State | On this error code |
| --- | --- |
| Reading with `order=desc` | Do not retry. Begin an oldest-first pass with no `page` and with `order` omitted or set to `asc`. |
| Reading oldest first | Do not retry. Mark the session incomplete. |

The oldest-first pass uses a request timeout of at least 5 minutes and ends when `next_page` is `null`. Storage is keyed on the message `id`, which is identical in both read directions, so messages fetched before the restart are not stored twice.

An incomplete session keeps the pages already read and does not halt the export of other sessions. The exporter logs the `request-id` response header so that an operator can pass it to the Anthropic representative.